**Same 1M context window on paper, yet less of my text seems to fit than on the Claude models from before Opus 4.7. Am I imagining that?**

You are not. Claude Opus 4.7 introduced the current tokenizer, the component that splits text into tokens, and it fits fewer words into the same number of tokens. With the current tokenizer, 1M tokens is roughly 555k words, or about 2.5M Unicode characters. Models before Claude Opus 4.7 fit about 750k words in 1M tokens.

The gap is about 195k words per million tokens. A 600k-word collection is below the older estimate and above the current one. These figures are approximate, so treat them as rough sizing guides and redo any word-based estimates made for models before Claude Opus 4.7.